**Q: I want a back-and-forth streaming conversation from Python. What should I use, and can I share that client between different async contexts?**

Use `ClaudeSDKClient`. Version 0.0.16 of the Python Claude Code SDK, renamed the Claude Agent SDK in 0.1.0, introduced it for bidirectional streaming conversation, where messages stream in both directions between your code and the agent.

Sharing it across async contexts is not possible on later releases. From version 0.0.22, `ClaudeSDKClient` could no longer be run in different async contexts, so keep each client within a single one. Code written for versions 0.0.16 through 0.0.19 that ran a client in several contexts needs restructuring when you upgrade.